A learning and development specialist has been given a single hour on the calendar to introduce a new AI tool to staff in very different roles. She needs an order for the material. Airtree, a venture capital firm, onboarded its staff to Claude Cowork in that amount of time. Its Data Lead built a one-hour course tailored to the firm's different functions. The course started with the basics, then connected tools the team already used, and built up to creating Skills, which Airtree staff use to automate routine tasks. Partner Jackie Vullinghs told Anthropic that each step compounded. By the end, Vullinghs said, the reaction was genuinely enthusiastic, unlike typical tool rollouts: not "this seems useful" but "this is going to change how I work."